**Style guide question: standardize on string model names across our Java services?**

*Strings seem simpler and uniform. I also assume every builder method in the Anthropic Java SDK takes one.*

Standardize on the typed constants instead, wherever the SDK defines one. Writing `Model.CLAUDE_OPUS_5` gets you auto-complete and deprecation warnings, which `Model.of(...)` and raw strings don't provide. Keep the string forms for values that are undocumented or not yet in your SDK version. Your assumption also needs adjusting: builder methods that take enum-like types such as `Model` or `AnthropicBeta` often have a `String` overload that calls `of(...)` for you, but not necessarily all of them do. Where one is missing, call `of(...)` yourself.

```java
MessageCreateParams params = MessageCreateParams.builder()
    .model(Model.CLAUDE_OPUS_5)
    .maxTokens(1024L)
    .addUserMessage("Hello, Claude")
    .build();
```